`anthropic-java-vertex`, `anthropic-java-bedrock`, `anthropic-java-foundry`, `anthropic-java-aws` and `anthropic-java-google-cloud` are the cloud platform artifacts of the Anthropic Java SDK. Each one serves Java code that reaches Claude through a particular cloud platform. The chosen artifact is added next to the main `anthropic-java` dependency, not in place of it, and carries the same version number. `anthropic-java-google-cloud` is in beta.